Some refusals logged by a gardening-advice app include a value that makes the retry cheaper, some show it as `null`, and older ones lack the field entirely. The developer isn't sure whether to retry in the last two cases.

That value is the token of fallback credit, a beta feature of the Claude API that credits a retry on a fallback model for what the first model read from its cache. A refusal without a token is still retried, just without one.

The two symptoms have different explanations. A missing field is fixed by sending the `fallback-credit-2026-07-01` beta on the first request, the one that may be refused. A `null` token most commonly means that the request read nothing from the cache, though that is not the only condition for getting a token.